The cold-start-interview skill, the professor's clinic setup in the legal-clinic plugin of Anthropic's claude-for-legal repository, names four occasions for its use. The first is a fresh install. The second is when the clinic's CLAUDE.md, the file holding the clinic context, still has placeholders. The third is redoing setup, which takes the `--redo` argument, and the fourth is re-checking integrations, which takes the `--check-integrations` argument.